**A teammate replies while Claude Tag is using your account's connectors**

You allow Claude Tag to use a connector from your claude.ai account for a task in a Slack channel, and a teammate joins the thread. Anything the teammate asks Claude to do gets the channel's admin-applied access, without your connectors. For your task, Claude is designed to follow your direction and read the teammate's posts as information, not instructions. These are the limits on personal connectors in a channel.